The Taokeh connector, which links Claude to one company in the Taokeh accounting software, includes a set of tools that create drafts for a person to approve in Taokeh. Among them are `create_asset_draft`, `create_asset_disposal_draft`, `create_bank_account_draft`, `create_bank_clearing_draft`, `create_bill_draft`, `create_contact_draft`, `create_contra_draft`, `create_credit_note_draft`, `create_customer_refund_draft`, `create_debit_note_draft`, `create_delivery_order_draft` and `create_delivery_order_invoice_draft`.